Gustavo's backend team works in an ordinary Git checkout that is continuously synced to Diversion. When a reviewer asks why a retry limit was lowered, he wants Claude Code to read the conversation behind that commit, but his workspace is Git, not a Diversion workspace.

The Diversion plugin for Claude Code covers this case with `ask-analyst-git`. It is the Git-workspace counterpart of `ask-analyst`, the component that reads AI conversations captured for Diversion commits. `ask-analyst-git` is meant for requests that require reading the AI conversations captured for commits in a `.git/` repository continuously synced to Diversion. The sync condition matters: the component is described for repositories that stay synced to Diversion, which is how Gustavo's checkout is set up.